**Q: I'm adapting S&P Global's funding-digest skill for our team and don't want the logos to look messy. What rules does it set for storing and showing them?**

The logo guidelines in the funding-digest skill, part of S&P Global's plugin in the anthropics/financial-services repository, say to save every logo to `/home/claude/logos/[company-name].png`. Each file is a 128×128 PNG with a transparent background. On the PowerPoint slide, logos appear 0.35"–0.5" tall, because they serve as accents rather than focal points. The skill also says never to mix logo styles randomly: if most companies resolve to brand icons, the few initial-based fallback logos should blend in naturally.